**Advice the agent uses but the developer cannot see**

An agent can revise its work on the strength of a consultation whose text never appears in the developer's event stream. This happens in Claude Managed Agents, under the `managed-agents-2026-04-01` beta, when the advisor (a stronger model the agent consults mid-turn) has output that Anthropic's policy withholds. The complete guidance still goes to the agent's working model, so the result benefits just as the consultation intended. Only the developer's observation changes. The name for this behavior is redaction, signaled by `redacted` content blocks.